After a game studio switched its dialogue-generation service from reading a token file to fetching the token in code, the Claude API began returning a `401`. On the Claude Console's **Authentication events** tab the reason reads `match_subject_prefix`.

The service authenticates with Workload Identity Federation, exchanging a JWT-SVID (a short-lived identity token from Idira Secure Workload Access) for an Anthropic access token. The token's `sub` claim holds a SPIFFE ID, the workload's identifier, and the federation rule's `subject_prefix` has to match it. The file had been written by spiffe-helper, whose SPIFFE ID can differ from the workload's own.

Read `sub` from the token. If it is the SPIFFE ID of the workload or of its spiffe-helper, update `subject_prefix` on the rule to match that ID.